**Q: Two tools priced the very same Claude eval run and disagree by a lot. Which one is broken?**

Possibly neither. The same run can show materially different costs under different accountings. An eval harness's ledger may count cache reads and writes in its own way, while the Claude API bills them from exact token counts at the cache breakpoints. Before you quote an absolute cost, check how the ledger prices cache reads and writes, and state the billing basis beside each figure. When you compare model and effort combinations, use ratios between cells costed on one shared basis, because those are more robust than absolute amounts.